A drone-survey company is buying its Claude access through Microsoft Foundry and needs long flight-planning chats to be summarized without losing the reasoning in recent turns. Procurement asks for the list of models and clouds where that works.

The feature is compaction with preserved thinking: the API writes the summary, and thinking blocks in the turns kept after it can stay valid. It is in beta, under the header `compact-2026-09-04`.

Supported models:

- `claude-fable-5-2`, `claude-fable-5-1`
- `claude-mythos-5-2`, `claude-mythos-5-1`
- `claude-opus-5-6`, `claude-opus-5-5`
- `claude-sonnet-5-6`, `claude-sonnet-5-5`
- `claude-haiku-5-5`

Microsoft Foundry offers it in beta. So do the Claude API, Amazon Bedrock, Claude Platform on AWS and Claude Models on Google Cloud (Google managed). The company can proceed on Foundry with a listed model, noting the beta status in its plans.